**Connected tools and web search in Claude's voice mode**

Connected tools, such as Gmail, Google Calendar, Google Docs, and Slack, are available to Claude in voice mode, its spoken conversation feature, and so is web search. They work the same way as in text chat and follow the rules of the user's plan: the Free plan can connect one tool, and paid plans can connect more. Two limits apply. Not every result can be shown on screen in voice mode, and using several tools at once can add a short delay.